**Two practices for a better diligence draft**

"Add an example to match" and "ask it to flag uncertainty" are two practices for improving a data room diligence draft in Claude Cowork. For the first, drop a prior diligence summary that you like into the working folder, and Claude matches its structure and headings. For the second, add "flag anything you're not confident about" to the prompt, so that you know which entries to verify first.